When cloud spend looks wrong partway through a month, any infra engineer on the team may want to check it using the team's tag scheme, threshold and list of accepted spikes. Claude Cowork supports this through skill sharing. Save those rules in a custom skill such as `/cost-anomalies` and share it, and teammates can run an identical analysis themselves.